**Which query does not provide depositAccountId for matchApAr**

When a sub-transaction is matched to an ERP invoice or bill with the TRES `matchApAr` mutation, `depositAccountId` must identify an ERP integration account, not a TRES internal or wallet account. The TRES Finance plugin's `tres-invoice-bill-matching` skill takes it from the `depositAccount` already set on the bill or invoice, or otherwise asks the user. One query in the skill's operations list looks relevant because it is described as covering payment accounts mapped to the chart of accounts (COA), yet it only maps wallet to asset within TRES and is ruled out for this value. That query is `paymentToInternalAccounts`.